**Is appending the tool output alone enough?**

*In my Python loop for the Claude Messages API, I run the tool and append only its results as a user message. I figured Claude already knows what it asked for.*

Your next request needs Claude's turn as well. Each `tool_use` stop adds two messages, in this order: an `assistant` message holding `response.content`, then a `user` message holding the tool results. Pass the same `tools` on every call.

```python
while True:
    response = client.messages.create(
        model="claude-opus-5-6",
        max_tokens=1024,
        messages=messages,
        tools=tools,
    )
    if response.stop_reason == "tool_use":
        tool_results = execute_tools(response.content)
        messages.append({"role": "assistant", "content": response.content})
        messages.append({"role": "user", "content": tool_results})
    else:
        break
```

Here `execute_tools` stands for your own function that runs the requested tools. This basic loop does not support async tools.